# How to complete a command name partway through a Claude Code prompt

Claude Code can complete a command name in the middle of a message, not only at its start. This is useful when you want to mention a command inside an instruction.

1. Write the first part of your prompt and leave a space.
2. Type `/` followed by the first letters of the command name:

   ```text
   run the tests, then /com
   ```

3. Accept a match. The steps depend on which renderer is active, and running `/tui` with no argument tells you which one you have.
   - **Fullscreen rendering:** a list of matches opens as you type, and none of its rows is highlighted. `Tab` inserts the top match. To take a different one, move to it with the arrow keys and press `Enter`. Pressing `Enter` without picking a row sends the prompt exactly as written.
   - **Outside fullscreen:** the remainder of the top match appears at the cursor as ghost text, a preview that has not been inserted yet. A count such as `+2` appears when more commands match. `Tab` inserts the match if there is only one. With several matches, `Tab` opens the list, and you choose with the arrow keys and `Enter`.
4. If you can't recall the name, type a bare `/` after the space and press `Tab`. Both renderers then list every command.

Matching looks at the beginning of command names, so typing a path such as `/tmp/notes.md` does not leave a list open.

Inserting a name mid-prompt does not make Claude Code execute it. Claude Code runs a command itself only when that command is at the start of your message.